**The Scheduled tasks toggle under the unified HIPAA configuration**

The **Scheduled tasks** toggle, found at Organization settings > Capabilities > Automation, decides whether developers' cloud scheduled tasks run in a Claude Enterprise organization with the unified HIPAA configuration applied. While it is on, those tasks run even if the **Cloud sessions** toggle for Claude Code is off. A task that came due while the toggle was off runs once, anywhere from seconds to about an hour after it is turned on. An organization that doesn't want cloud scheduled tasks should make sure the toggle is off.